`session_id`, `surface`, and `vendor` on Claude for M365 diagnostic log records mirror attributes found on spans. `session_id` has the same value as `session.id`, `surface` matches `agent.surface`, and `vendor` matches `agent.vendor`. Two further attributes, `office.platform` and `office.host_detail`, give the Office platform and, in Outlook, the Outlook client, when the add-in recorded them. Diagnostic log records are the warnings and errors that the add-ins for Excel, PowerPoint, Word, and Outlook send to a custom OpenTelemetry collector.